The cold-start-interview skill, part of the corporate-legal plugin in Anthropic's claude-for-legal repository, lists several occasions for its use. It is meant for a fresh install, and for the case where the plugin's CLAUDE.md (the config file holding the practice profile) still contains `[PLACEHOLDER]` markers. It also applies when a user is starting a new deal, wants to re-check integrations, or needs to refresh one module of the profile.